# Access review interview: who can use which credential

A reviewer met the owner of two Claude Managed Agents (beta) workloads: a public chat agent and an internal release agent.

**Reviewer:** Both workloads live in one workspace. What keeps the chat workload away from the release vault?

**Owner:** Nothing in the code references it.

**Reviewer:** That is a convention, and it enforces nothing. A vault is the store for agent secrets, and whoever can start sessions in a workspace can reference the vaults there. These workloads differ in trust level, so their vaults go in separate workspaces, and each workload is held to one workspace.

**Owner:** How do we hold it there?

**Reviewer:** Where you can, use a Workload Identity Federation rule enabled only in that workspace. Federation hands your application short-lived Claude API access tokens, which leaves no long-lived Claude API key to leak. If federation is not an option, use an API key scoped to the workspace.

**Owner:** Since those tokens are short-lived, could the release agent keep one in its vault?

**Reviewer:** No. The agent should get neither a Claude API access token nor a Claude API key. Sandbox code can use a vaulted one to call the Claude API directly and do all that it allows: start sessions, delete them, run web search and web fetch. Tool settings, approvals and the budget do not cover such calls. In a `limited` environment they go through only if `allowed_hosts` lets the sandbox reach `api.anthropic.com`, so check that list as well.

**Owner:** The release agent also has a mounted GitHub repository.

**Reviewer:** Sandbox code can fetch from and push to that repository with its token for the entire session. Does the agent push?

**Owner:** It only reads the changelog.

**Reviewer:** Then issue a fine-grained token with minimum permissions and no write access.